An engineering manager at a game studio has written a question that rates each pull request's risk. She wants to watch the ratings for a while before they change how many people must sign off.

Claude Approvals, in public beta for Team and Enterprise organizations, handles this with `advisory`. Her question is a custom classifier, meaning a question about a pull request that a Claude model answers. In the root `.claude/approvals.yml`, she picks a rule that has a `verdict` and whose `paths` match the files she wants judged. She lists the classifier, for example `repo/change_risk`, under that rule's `advisory`.

Listed there, the classifier runs and decides nothing. The trial isn't free: the classifier is billed while it runs under `advisory`. Once she trusts the answers, she lets a rule depend on them by naming the classifier in a condition.